**I follow heavily shorted stocks and a friend mentioned an ORTEX plugin for Claude. What short-selling numbers would I get from it?**

Short interest is the headline data in the ORTEX plugin for Claude. The plugin's marketplace listing names four measures under that heading: how heavily a stock is shorted, what it costs to borrow the stock, days to cover, and the shares left to borrow. On top of those it supplies the ORTEX short score. All of this comes from ORTEX's proprietary stock and financial data, and the plugin bundles an analyst skill that, according to the listing, shows Claude how to read short-selling signals together.